`buddy/device/apps/hello_cardputer.py` is the file that the `cardputer-buddy` skill, part of Anthropic's cwc-makers plugin, recommends cribbing from when writing a new app for the Cardputer-Adv. The skill describes it as the smallest example of three things: keyboard polling, font, and exit conventions. The file is found in the local `build-with-claude` clone.